On first start, Claude Desktop asks a new user about their role and then leads them through a guided setup. An administrator who wants new users to bypass both steps has been able to do so through managed configuration since v20.10192.0, which shipped on 2026-12-29. The value to deploy is `true`, and the key that takes it is `disableFeatureDiscovery`.